**Q: I'm new to this. I asked Claude in our Slack channel to query a database and the client tool wasn't there. What are we missing?**

Your channel probably needs an environment. Claude Tag (Claude in Slack) runs every channel session in a sandbox, and that sandbox starts with a standard set of tools. When a channel's work calls for something outside that set, the fix is to give the channel an environment.

Typical reasons include a language runtime, a database client like the one you wanted, a set of environment variables, or broader web access. An Owner has to create the environment and choose it for the channel, so take the request to them. If the database also needs a password or token, that credential goes in a connector, never in the environment's variables.